Confidential or private material on a website needs to be limited to authorized users, and it should not surface when Claude answers with web search. One measure handles both needs for any content type: putting the files behind a password. Once they are password-protected, Claude outputs that depend on web search won't include them. Timing differs for material that Claude's search results already contain, since that material drops out only eventually rather than at the moment of protection.